Each advisor consultation in Claude Managed Agents (beta) passes the primary thread's conversation so far to the advisor, which is the model that the agent consults mid-turn for guidance. The input to a consultation therefore depends on how much conversation has accumulated. A consultation made late in a long session uses more input tokens than one made near the start.